An interior design studio wants to hand Claude last year's pitch deck and receive a refreshed one. The prototype copies each slide's text into the prompt, then someone pastes the answers back into PowerPoint manually.

Agent Skills such as Anthropic's `pptx` Skill can work with real files, and the Files API moves them in and out. For input, upload the old deck with the Files API and reference it in the Claude Messages API request through a container upload block. The request also lists the Skill under `container` and includes the code execution tool, which Skills require.

Output travels through the same API. The Skill creates the new deck during code execution, and the response carries its `file_id` in a code-execution tool result block. In the Python SDK, `client.files.download(file_id=file_id)` retrieves the content.